"Meta Platforms, Inc." and "Facebook" illustrate how a company's name in SEC filings may differ from the name people commonly use. Searching by ticker symbol finds the filings reliably. The target is the most recent quarterly 10-Q, or the annual 10-K if the quarter in question is Q4. This advice to Claude comes from the workflow of the earnings-analysis skill, in the earnings-reviewer plugin of Anthropic's anthropics/financial-services repository.